# Local process or deployed connector: the two paths compared

The Managed Agents TypeScript MCP server quickstart (`managed-agents/mcp-server-typescript`, anthropics/claude-quickstarts) lets Claude clients chat with the Claude Managed Agents in a workspace. The client determines the transport, meaning the channel between client and server.

| | Local path | Connector path |
|---|---|---|
| Client | Claude Desktop, Claude Code | claude.ai, as a custom connector |
| Transport | stdio | Streamable HTTP |
| How the client reaches it | A local process | A deployed URL plus a bearer token |
| Entrypoint | `src/server.ts` | `src/server-http.ts` |

**What the paths share.** The quickstart as a whole needs Bun, the `ant` CLI at 2.0 or later (installed with `brew install anthropics/tap/ant`) and `@anthropic-ai/sdk` ≥ 1.0.0. For Anthropic authentication, you either run `ant auth login` once or take an API key from platform.claude.com and put it in `.env` as `ANTHROPIC_API_KEY`.

The guided setup also starts the same way for both:

```bash
cd managed-agents/mcp-server-typescript
bun install
claude "walk me through setting this up"
```

At that point the paths fork. Claude reads the quickstart's `skill.md`, which holds the mental model, setup instructions for both clients, gotchas and debugging notes. It asks which client is the target and proceeds down that branch.

**What the HTTP path adds.** `src/server-http.ts` authenticates callers with bearer auth and checks the Host and Origin of requests. By default it listens on loopback, at `127.0.0.1`. Binding any other `HOST` requires `ALLOWED_HOSTS`, the public hostname that clients will use, and the server will not start on that `HOST` until the setting is in place.